A test user's organization, once linked to a Linked billing app (Claude Platform OAuth, beta), is a paying organization. Anthropic charges it real money for every request that the developer bills to it, in the same way it charges any customer. The guardrail before launch is a monthly spend cap: each person who links while the app isn't live must set one, and its value must be $50 USD or less.